**A correctly spelled setting rejected as unknown**

After moving code to a new environment, a team finds that its Claude Opus 5.5 requests are rejected as though the thinking `display` field held a made-up value, yet the field reads `"updates"` with no typo. The Claude API treats that value like any unrecognized one, answering with a 400 `invalid_request_error`, unless the request also carries the beta for progress updates (Claude's notes between tool calls). The thing to check for is `thinking-display-updates-2026-08-18`.